An on-demand `compaction` block marks the spot where the Claude API inserts the summary; every message after it reaches Claude unchanged (beta header `compact-2026-09-04`). Suppose the summarized history ended on a `user` turn and the reply arrived while the summary was still being written. The summary does not cover that reply, so it goes right after the block. The request then opens with two `assistant` messages in a row, which is fine because the block is still first. Compaction in the background builds on this behavior.